**I set the WebFetch cache time to 0 so Claude Code would always fetch fresh pages, but I'm still getting cached ones. What gives?**

A value of `0` doesn't switch the cache off. `CLAUDE_CODE_WEBFETCH_CACHE_TTL_MS` is the number of milliseconds that Claude Code's WebFetch tool keeps each fetched page cached, and `0`, a decimal, or any spelling other than plain digits keeps the default of `900000`, which is 15 minutes. For fresher pages, give it a small positive number, such as one minute:

```json
{
  "env": {
    "CLAUDE_CODE_WEBFETCH_CACHE_TTL_MS": "60000"
  }
}
```

Claude Code reads this value once per launch. If you change it in a settings `env` block like the one above, it applies the next time you launch `claude`, not in the session already running.